Every night, a bakery chain's live ordering system commits real flour and butter purchases for forty shops. The developer wants to drop in extra instruction folders for Claude, and she has been treating them as harmless configuration that anyone can suggest.

Those folders are Agent Skills, packages that give Claude new capabilities through instructions and code. Adding one should be treated like installing software. Use Skills only from trusted sources, which means Skills you created yourself or obtained from Anthropic.

Extra care applies when a Skill is integrated into a production system with access to sensitive data or critical operations, and placing nightly purchase orders is a critical operation for this chain. So she admits the reorder Skill her team wrote and Anthropic's pre-built `xlsx` Skill. Anything from an untrusted or unknown source calls for extreme caution and a thorough audit before use.